An operations engineer's month-end job prints "done" as soon as Claude replies. One morning the controller opens the output folder, finds no spreadsheet, and asks why the log claimed success.

The job should look at the download results before announcing anything. The Claude Cookbook notebook "Claude Skills for financial applications" does so in Python after generating a workbook with Anthropic's Excel skill (`xlsx`). Its helper `create_skills_message` returns the API response and the results of downloading the generated files. The notebook prints a summary, then confirms that at least one result exists and that the first one succeeded:

```python
print_download_summary(results)
if len(results) > 0 and results[0]["success"]:
    print("Portfolio analysis Excel created successfully!")
```

`print_download_summary` is one of the notebook's own utilities, imported from `file_utils`. The condition inspects only the first result. The notebook requires Anthropic's Python SDK 2.0.0 or later.